**Blocking a pending tool call through `runner.Params` in Go**

*Claude just asked to call my delete tool. I edited `runner.Params` right then, expecting the call to be cancelled, and my handler ran anyway. Bug in the Go SDK?*

No bug. In the Claude API Go SDK's beta tool runner (`BetaToolRunner`, which drives the tool-use loop automatically), a change to `runner.Params` takes effect only on later requests. A call that Claude has already made came back from an earlier request, so editing the parameters does nothing to it. The runner still executes the tool and appends the result.

To stop a specific call, add an approval check at the top of that tool's handler function. If the check fails, return an error before any deletion happens, and Claude receives that error as the tool's result.